`suppress_notification` is an option on the approve and deny calls for spend limit increase requests in the Claude Enterprise Admin API (public beta, for Enterprise plans with usage credits enabled). By default, Anthropic emails the member when their request for a higher usage credit limit is approved or denied. Passing `suppress_notification: true` stops that email, which suits an organization whose own system notifies the member. It applies to these two endpoints:

```
POST /v1/organizations/spend_limit_increase_requests/{id}/approve
POST /v1/organizations/spend_limit_increase_requests/{id}/deny
```